**Our OAuth app does both Sign in with Claude and Linked billing. Which publishing process do we follow?**

Follow the Linked billing one. When an OAuth app in the Claude Console offers Linked billing as well as Sign in with Claude (a beta feature that lets people sign in to your product with their Claude account), you test and publish it using the "Test and publish your app" process for Linked billing. That changes the route to going live, but it doesn't exempt the sign-in side from anything: the sign-in rules for Sign in with Claude apps still apply to the combined app. Only a confidential client, meaning an app whose back end authenticates with a signed JWT or a client secret, can add Linked billing.